**Life Sciences Verification Program use cases and flagged messages**

The Life Sciences Verification Program (beta) adds one check for Claude Science users whose message is flagged, which can show up as Claude switching models or pausing. The check applies if your organization is in the program and your admin has assigned you more than one use case. Confirm that the selected use case matches your work, and switch it if it doesn't. The Help Center article at support.claude.com/en/articles/16975617 explains how to check or switch.